A smart-home hub ships with a seldom-used thermostat scheduling tool, and owners can also pair new gadgets while talking to the assistant. The developer wants neither kind loaded up front and planned to inject both as messages.

The Claude API treats them differently. The thermostat tool is known at the first request, so it belongs in `tools` with `defer_loading: true` and is shown later by reference. A freshly paired gadget's tool is new, so it is added by value under the beta `inline-tools-2026-09-15`, in an appended `role: "system"` message. It can be deferred too, with the flag inside `definition`:

```json
{
  "type": "tool_addition",
  "tool": {
    "type": "tool_definition",
    "definition": {
      "name": "set_blinds",
      "description": "Raise or lower the blinds.",
      "input_schema": {"type": "object"},
      "defer_loading": true
    }
  }
}
```

A deferred definition must never carry `cache_control`, and `tools` should keep at least one non-deferred tool.